Use `/claude-api preserved-thinking-migration` when your code might edit the history that precedes Claude API `thinking` blocks. Open the repository that builds your requests and invoke this `claude-api` skill subcommand in Claude Code:

```text
/claude-api preserved-thinking-migration
```

Five steps follow: Scope, Find, Measure, Fix, and Report. The test requests and replays it sends are real Messages API requests charged at the model's normal rates. Before sending them, the skill tells you the cost and asks for approval.